**What kind of integration the Claude Tag PagerDuty connector is**

Claude Tag's PagerDuty connector works by calling PagerDuty's HTTP API, which gives Claude access to incidents and on-call schedules. Two similar-sounding things should not be confused with it. It is not an MCP (Model Context Protocol) server, and it is not one of the personal connectors that a member sets up in claude.ai. An admin adds it for Claude Tag under Organization settings.